A 404 error on the request that resumes a paused turn calls for a replay. On a Claude API message thread (beta), a response with `stop_reason: "pause_turn"` is normally resumed by a continue request with `"messages": []`. When that request returns 404, send the full conversation in a new create request (`"thread": {"type": "create"}`), with `system` and `tools`. The paused response is part of that conversation and has to be included in the replay.